**Got a 429 pulling messages for one huge local session. Did my org hit its Compliance API quota?**

It may not have. The local session messages endpoint, `GET /v1/compliance/apps/sessions/local/{session_id}/messages`, serves sessions that ran on users' machines, and on a very large session it might return a 429 known as "Server busy reading large transcripts". Despite the status code, that response is not a rate limit, and it does not reflect any limit placed on your organization.

No request budget is behind it, and no other Compliance API endpoint returns it. A 429 from this endpoint can still come from the shared limit of 600 requests per minute per parent organization, so work out which of the two you received before concluding that your quota ran out.